# Moving through a conversation in Claude Code's fullscreen rendering

Fullscreen rendering is a research-preview mode of the Claude Code CLI, switched on with `/tui fullscreen`, that draws on the terminal's alternate screen buffer. The conversation lives there instead of in the terminal's scrollback, so Claude Code does the scrolling itself.

Four inputs cover everyday navigation. `PgUp` and `PgDn` move the view half a screen up or down. `Ctrl+Home` goes to the beginning of the conversation. `Ctrl+End` goes to the newest message and switches auto-follow back on, although it doesn't reach Claude Code from a Mac keyboard. The mouse wheel moves a few lines at a time. The scroll actions can be rebound, and the set of actions also contains half-page and full-page variants that have no key assigned until you bind one.

Auto-follow is the behavior that keeps the view on the latest output. Scrolling up pauses it, so text that streams in while you read doesn't drag you to the bottom. The pause outlasts the response: when streaming finishes, the view remains where you left it.

Two on-screen elements appear only while you are scrolled up. At the top of the conversation, a dim header row displays the most recent prompt that has moved above the visible area, and a click on that row takes you to the prompt. At the bottom edge of the transcript, a floating `Jump to bottom` button appears, and it reports new output with a count such as `3 new messages`. Following resumes when you click the button, press `Ctrl+End`, or scroll all the way down.